**One loop reads every response in a TypeScript Agent SDK session**

A single loop covers a whole multi-message conversation in the TypeScript Claude Agent SDK. The messages of the first response arrive, then those of the second, and so on in order, with a result message closing each response. Two things have to happen before iteration stops: the async generator passed as `prompt` has returned, and the last response's result message has arrived. That loop is `for await` over `query()`, shown here with a prompt generator named `messages()`:

```typescript
for await (const message of query({ prompt: messages() })) {
  console.log(message.type);
}
// Reached after the generator returns and the last result arrives.
```